**Messages API or Message Batches API: who retries when the key service is down?**

This comparison applies to a Claude Platform workspace with a customer-managed key (CMEK), meaning a key that your organization holds in AWS KMS, Google Cloud KMS or Azure Key Vault and that Anthropic uses to encrypt your data. It covers one event only: that key management service can't be reached.

| Question | Messages API | Message Batches API |
| --- | --- | --- |
| What happens to a request? | It returns a 503 error with the code `cmek_key_unreachable`. | It's retried for you. |
| Who retries? | Your application can. | The API does. |
| When does retrying end? | When your application stops. | When the key is available or the batch expires. |

Failures don't always begin at once, because requests can keep succeeding for up to an hour after the service becomes unreachable.

For a chat product built on the Messages API, treat `cmek_key_unreachable` as a retryable error with a known cause: the service holding the workspace's key is out of reach. Retrying is allowed, yet the outage ends only when access to the key management service is restored, so route the error to whoever operates that service.

For an overnight classification job on the Message Batches API, you don't need your own retry loop for this event. The limit to watch is batch expiry, since the automatic retries stop there.

Neither API avoids the underlying problem. After the key stops working, Anthropic can't decrypt what it protects until the key management service is reachable again.

A revoked or disabled key is a separate event with its own fix, which is to re-enable the key or restore Anthropic's access to it.